Sometimes Claude Code's auto mode, where a classifier screens tool calls in place of routine prompts, halts Claude on something you actually wanted done. The fix is on screen, in the prompt that reads `Blocked by auto mode`, where allowing the action lets Claude try it again. When the action is a shell command and you want Claude Code to be able to record a permission rule matching that exact command, the option to choose is **Always allow**.